Server-side refusal fallback, the beta that lets another model re-serve a declined request, comes in a `"default"` form and an array form. Both are documented only for the Claude API and Claude Models on Google Cloud (Anthropic managed). On other platforms, code using the Anthropic C# SDK sets a `BetaRefusalFallbackHandler` in `Handlers` on that platform's client. The shape is shown here on `AnthropicClient`:

```csharp
new AnthropicClient { Handlers = [new BetaRefusalFallbackHandler { Fallbacks = [new("claude-opus-4-8")] }] }
```